TDDs, PRDs and RFCs are the technical documents that Claude is asked to analyze in Anthropic's enterprise chatbot example, and engineering, product and ops teams are the audience for the actionable insights it is asked to provide. Stating duties this concretely makes them part of the role's definition, next to the persona's name and tone. Both duties are written in the system prompt, the place where a role is set, for the persona called AcmeBot.